**Q: I figured listing spend limits would be the way to see how much each person has spent so far this period. Is `GET /v1/organizations/spend_limits` the call for that?**

A: Not quite. That call is List Spend Limits, which Anthropic describes as listing the organization's spend limits. The Claude API's beta Organization endpoints have a separate call for your question, List Effective Spend Limits:

```
GET /v1/organizations/spend_limits/effective
```

It lists each member's effective spend limit along with that member's period-to-date spend, meaning the amount spent so far in the period. With both figures reported per member, you can compare a person's spending against their limit. The path differs from the plain listing only by the trailing `/effective`.